**How to find and read a state's Medicaid policy index (anthropics/healthcare fraud-detection skill)**

These steps follow `state-policy/CRAWL.md`, the crawl instructions that the fraud-detection skill in Anthropic's healthcare plugin gives Claude. An index here means the page where a state Medicaid agency lists its provider manuals or policy guidelines.

1. **Run the search.** Substitute the state's name into this query:

   ```
   <state name> Medicaid provider manual policy guidelines billing site:.gov
   ```

2. **Choose the agency's own page.** The goal is the state Medicaid agency's provider-manual or policy-guidelines index. A summary page from CMS.gov or KFF is the wrong target.

3. **Watch for familiar names.** Common patterns include `eMedNY` for New York, `TMHP` for Texas, `Medi-Cal` for California and `AHCA` for Florida. The instructions also list `HHSC`, `DMAS`, `MassHealth`, `TennCare` and `AHCCCS`.

4. **Open the page in Chrome.** Load it with `mcp__claude-in-chrome__navigate` and read it with `get_page_text`. The browser is used because curl often receives HTTP 403 errors from state sites.

5. **Pick out the relevant documents.** Policy and billing-guideline material tends to carry one of these labels:
   - "Provider Manual"
   - "Policy Guidelines"
   - "Billing Guidelines"
   - "Coverage Policy"
   - "Clinical Coverage"
   - "Provider Handbook"

   Per-specialty PDFs also count.

The links gathered this way go into that state's `<state>.json` config later in the same pass of the loop.